`file.upload` is the action in Claude for Office `access_policies` that decides whether a file may be attached as an upload. It can be keyed off the attached file's own Microsoft Purview sensitivity label, and this covers Office files and PDFs. To refuse uploads that carry a given label, an admin writes a `deny` whose resource has type `uploaded_file` and matches the label's GUID:

```json
{
  "effect": "deny",
  "action": "file.upload",
  "resource": {
    "type": "uploaded_file",
    "identifiers": [{ "type": "mip_label_guid", "equals": "<guid>" }],
    "description": "Confidential - Restricted"
  }
}
```